**Q: I'm new to administering Claude for our company. Should every skill I roll out be switched on for everybody from the start?**

Not every one. On Team and Enterprise plans, skills that an owner provisions are enabled by default for everyone, and users can toggle individual skills off if they choose. Still, the default status deserves a deliberate decision for each skill.

Enable a skill by default when it is broadly useful to most of your users, such as a company-wide document style workflow. Keep specialized skills disabled by default for the people who don't need them. If a skill matters to only one team and you're on an Enterprise plan, you can also bundle it into a plugin and assign that plugin to the team's group, so that only its members see it.